**Q: When creating a Managed Agents agent in Rust, is `.build()` the last call?**

With most Rust builders I set everything and finish with `.build()`. Does `AgentCreateParams` follow that order for the system prompt and tools?

**A:** The pattern for the Anthropic Rust SDK puts `.build()` in the middle. `name` and `model` go on the builder first. After `.build()`, you chain `.system(...)` and `.add_tool(...)` onto the resulting params:

```rust
use anthropic::types::beta::agents::{
    AgentCreateParams, BetaManagedAgentsAgentToolset20260401Params,
};

let toolset = BetaManagedAgentsAgentToolset20260401Params::new();
let params = AgentCreateParams::builder()
    .name("Coding Assistant")
    .model("claude-opus-5-6")
    .build()
    .system("You are a helpful coding assistant.")
    .add_tool(toolset);
let agent_id = client.beta().agents().create(params).await?.id;
```

The final line calls the beta Managed Agents create method and keeps the new agent's ID for later reference.